Why did a support engineer's prompt, typed as "PKCE Token Refresh fails", get recognized as an authentication question despite the capitals? He is trying out the example `zoom-general` router from the partner-built Zoom plugin in Anthropic's knowledge-work-plugins repository.

Its `detectSignals` function lowercases the query and then sets 19 boolean signals, each one a flag for a topic, by substring matching against a keyword list:

```ts
const hasAny = (q: string, words: string[]): boolean => words.some((w) => q.includes(w));
```

The `oauth` signal fires on "oauth", "pkce", "authorization code", "account_credentials" or "token refresh", so his prompt matched twice. The `webhooks` signal fires on "webhook", "x-zm-signature", "event subscription" or "crc". The `mcp` signal responds to phrases such as "zoom mcp", "mcp server", "tools/list", "tools/call" or "semantic meeting search". One matching keyword anywhere in the text is enough to set a signal.